The language setting in the Claude web and desktop apps lists 11 options for the interface. They are English, French, German, Hindi, Indonesian, Italian, Japanese, Korean, Portuguese (Brazilian), Spanish (Latin America) and Spanish (Spain). These options control how the app itself is displayed, and they do not limit the languages in which a user can chat with Claude.